**Q: Why list what a job doesn't cover? Isn't describing the scope enough?**

The gotchas file for the proposal-builder skill in Anthropic's Small Business plugin says it isn't enough. It calls for an explicit "not included" list naming things a reasonable customer might assume are covered but aren't. According to the file, scope disputes are the single largest source of lost margin in service businesses, and every one of them starts with something nobody wrote down. Its example of the failure is a proposal that describes only the scope: the customer assumes ductwork is included, and it wasn't. The file says the exclusions list costs three lines and prevents the argument entirely.